# Design note: network layout for a Claude Code self-hosted environment with an Agent Proxy

**Scope.** This note covers where each component runs once a self-hosted Agent Proxy (public beta, requires Claude Tag) joins a Claude Code self-hosted environment. The proxy sits between sessions and the services they call, checks requests with Anthropic, and adds saved credentials.

**Placement.** Without the proxy, the setup consists of the environment, the runners, and the sessions. The proxy is a fourth component and cannot share a host with a runner. Give it a dedicated machine or a dedicated Kubernetes pod in your network.

**Traffic by component.**

| Component | Route |
|---|---|
| Runner registration and polling | Through the proxy, by default |
| A session's requests to services | Claude Code on the runner sends them to the proxy |
| A session's Anthropic API calls | Also sent to the proxy, which forwards them to Anthropic |
| Orchestrator polling | Directly to Anthropic |

**The orchestrator exception.** The orchestrator is the optional component that starts on-demand runners. It polls Anthropic itself and does not use the proxy for that. A deployment that includes an orchestrator has one polling path that goes through the proxy (the runners') and one that does not (the orchestrator's).

**Egress rule.** A runner's egress rule determines which destinations its sessions can reach. Sending traffic to the proxy does not close other routes, because a session can connect to anything that the rule permits. Limit each runner's egress rule to the proxy. Anthropic API calls do not call for a wider rule, since Claude Code sends them to the proxy along with the rest of the session's requests.